**Q: Where does Claude for Desktop keep its MCP config? I need the path for Mac, Linux and Windows.**

The file that configures Model Context Protocol (MCP) servers is named `claude_desktop_config.json` on all three systems, and only the folder differs:

- macOS: `~/Library/Application Support/Claude/claude_desktop_config.json`
- Linux: `~/.config/Claude/claude_desktop_config.json`
- Windows, in PowerShell notation: `$env:AppData\Claude\claude_desktop_config.json`

If VS Code is installed, each can be opened from a terminal:

```bash
# Linux
code ~/.config/Claude/claude_desktop_config.json
# macOS
code ~/Library/Application\ Support/Claude/claude_desktop_config.json
```

```powershell
code $env:AppData\Claude\claude_desktop_config.json
```

The macOS shell command escapes the space in `Application Support` with a backslash. Create the file when it isn't there yet.